**Code review: a Claude Tag domain update that drops methods**

*Context:* a Python script calls the Claude Tag API (beta, for Claude Enterprise organizations only). It edits a domain entry, the rule in a Claude Tag Bundle that allows or blocks Claude's requests to named hosts. The entry is an allow entry for `status.example.com` with the default methods, and the author wants Claude to be able to send `POST` too.

Submitted change:

```python
domain = client.beta.organization.claude_tag.bundles.domains.update(
    "apr_01Tk7mWb4XcQ9dF2yLs8Vn3e",
    bundle_id="capp_011CZkZjLP1cWxj5EtMmdgbq",
    match={"methods": ["POST"]},
)
```

**Blocking comment.** Lists aren't merged on update. Whatever list goes out overwrites the stored one, so this call leaves the entry matching `POST` alone, and `GET`, `HEAD`, and `OPTIONS` disappear from it. Send the whole set:

```python
domain = client.beta.organization.claude_tag.bundles.domains.update(
    "apr_01Tk7mWb4XcQ9dF2yLs8Vn3e",
    bundle_id="capp_011CZkZjLP1cWxj5EtMmdgbq",
    match={"methods": ["GET", "HEAD", "OPTIONS", "POST"]},
)

print(domain.match.methods)
```

**On leaving out `hosts`.** That part is right. A field absent from the request retains its current value, so the hosts survive untouched. The `apr_` ID also stays the same, and other scripts that refer to it need no edits.

**On reusing this helper.** The pull request suggests calling the same function later to flip entries from allow to block. Don't assume that this request shape covers it, since switching between the two actions takes more fields than a change to the match does.

**On where this runs.** The script accepts any Bundle ID, but certain Bundles are editable only in claude.ai. The Bundle that an on-call setup attaches is one of them, and the API can't change it. Exclude such Bundles from the script's input.